Some parts of a HubSpot deal are considered owner-managed, and for that reason a deal cleanup in Anthropic's Small Business plugin must not write to them. Custom properties of any kind fall into this group. So do three named properties: the stage in `dealstage`, the `pipeline`, and the owner in `hubspot_owner_id`. This never-write instruction for cleanup is part of the `crm-autopilot` skill in the anthropics/knowledge-work-plugins repository.